Rafael, an indie game developer, dragged an install link into Blender, approved a prompt, and then found no new add-on. He wants Claude Desktop to work on his level scene and thinks the install failed.

He is only halfway through. The add-on for Claude's Blender connector, which lets Blender and Claude Desktop communicate, takes two drags of the same link:

1. Open the Blender MCP Server page in a browser alongside Blender.
2. Drag the install link from that page into the Blender window. Blender prompts to add the lab extension repository, and Rafael must allow it.
3. Drag the same link into Blender a second time, which installs the add-on.

Rafael completed only the first drag, so repeating it finishes the installation. The connector must also be added in Claude Desktop on the same machine.